**Design note: one key, several meanings in Claude Code**

Claude Code assigns shortcuts per context, a named situation such as `Chat`, `Settings`, `Pane` or `Agents`. The same key can therefore run different actions depending on what is on screen, and a binding block in `~/.claude/keybindings.json` must name the context it is meant for.

Space shows the pattern. In `Chat`, with voice dictation enabled, it is the default for `voice:pushToTalk` and dictates a prompt, by holding or by tapping according to the `/voice` mode. In `Settings`, Space joins Enter on `select:accept`, which changes the selected setting or opens its submenu.

Escape varies as well. In a pane drawn by a mod, the `Pane` context binds Escape, along with Tab, Shift+Tab and Enter, to the above-prompt actions used by the band above the prompt, so Escape returns focus to the prompt. The pane's input fields and selects use `AbovePromptInput` and `AbovePromptSelect`. In `Settings`, Escape runs `confirm:no`, yet it rejects nothing. Settings apply the moment they are changed, and the panel closes with those changes saved.

Unmodified characters serve as commands in `Settings`. The / key (`settings:search`) enters search mode, T (`settings:sortByTokens`) toggles sorting the `/skills` list by token count, and R (`settings:retry`) retries loading usage data on error.

Agent view, opened with `claude agents`, has an explicit rule for overlaps. Its `Agents` context (v2.1.257 or later) takes priority on any key it binds, and a `Chat` or `Global` binding on that key is ignored while the view is open. Ctrl+S is the standard case: it switches the session grouping in agent view and does not trigger the default `chat:stash`.